**How a Bedrock agent reaches its memory store**

No directory mount exposes a memory store to an agent in the Claude Managed Agents beta on Amazon Bedrock. The agent works with memory through tool calls, and by default nobody is asked before those calls run: the agent can write a memory or delete one unapproved. This follows from the default permission policy, `always_allow`, which applies if the toolset's `default_config` specifies none. The toolset to include in the agent's tools is the memory toolset, identified as `memory_toolset_20261030`.